Users of Claude Desktop on third-party (3P) deployments may be asked to approve settings that arrive from a bootstrap server, such as connectors, helper scripts, inference endpoints and sign-in addresses. By default that prompt disappears only when the server's URL came from machine-wide device management. One boolean, added in 1.26832.0, changes this: `trustBootstrapDelivery`. Turning it on skips the prompt, while setting it to `false` is the only way to keep users being asked on devices where a machine-wide profile sets `bootstrapUrl`. A bootstrap server's own response cannot set it.